**Claude Cookbook, starter apps, courses and Claude Code**

The Claude Cookbook, at platform.claude.com/cookbook, collects code samples and patterns for Claude Platform. Starter apps are deployable projects to build on, kept in the GitHub repository `anthropics/claude-quickstarts`. Courses are interactive and are found at academy.claude.com/courses. Claude Code is a different kind of resource: an agentic coding assistant, with documentation at code.claude.com/docs.